**`kill_subagents`**

`kill_subagents` is the custom tool with which the lead agent cancels running helpers that it no longer needs, in the Claude Cookbook's async subagents pattern (Anthropic Python SDK, `asyncio`). Its required input `subagent_ids` is an array of strings with `minItems` 1. The handler touches only IDs whose task is in the `helpers` dict and not yet done, marks them "done" on the shared hub, and awaits them.

```python
async def _kill(block):
    killed_ids, to_await = [], []
    for sid in block.input["subagent_ids"]:
        if sid in helpers and not helpers[sid].done():
            helpers[sid].cancel()
            hub.status[sid] = "done"
            to_await.append(helpers.pop(sid))
            killed_ids.append(sid)
    await asyncio.gather(*to_await, return_exceptions=True)
    return f"cancelled: {', '.join(killed_ids)}" if killed_ids else "no matching active helpers"
```